**A Zoom Meeting SDK token should begin with "eyJ" and have two dots in it, right?**

Yes. The Windows authentication guide in the Zoom plugin, which is partner-built and published in Anthropic's knowledge-work-plugins repository, gives three traits of a valid JWT (JSON Web Token) for the Zoom Meeting SDK. It starts with `eyJ`, it contains two periods (`.`) that divide it into three parts, and its length is 200-500 characters. The guide's truncated example looks like `eyJhbGciOiJIUzI1NiIsInR5cCI6IkpXVCJ9.eyJhcHBLZXk...`. A string with a different prefix, another number of periods, or a length outside that range does not match the format that the guide describes.